When Zoom Video SDK recordings bound for your own Amazon S3 bucket need troubleshooting, two kinds of error are worth searching for on the AWS side: `AssumeRole` errors and `PutObject` errors. This command filters by event name to find the first kind:

```bash
aws cloudtrail lookup-events \
  --lookup-attributes AttributeKey=EventName,AttributeValue=AssumeRole
```

The service it queries is AWS CloudTrail, which the partner-built Zoom plugin's guide to Bring Your Own Storage (BYOS), kept in Anthropic's knowledge-work-plugins repository, recommends checking.